A network grown threefold, packed-out AI events and direct feedback given to the team are what one student reported from serving as a Claude Ambassador in Anthropic's campus program. The student ranked the role among the most rewarding parts of their time at university and also mentioned having "built amazing friendships." That account comes from Zain Mirza of LSE.